The customer-inquiry-intake skill in Claude for Manufacturing starts by having Claude find the plant setup. From the task's own folder, never using `cd` into the plugin, Claude runs:

```
python3 -I <this skill's folder>/../../shared/scripts/plant_setup.py find
```

Claude then does the `setup_page_first` step and reads the profile at `profile_path` and any rate at `rates_path`. The plant capability profile, captured during `onboarding`, and the plant constraint set both come from `## Plant context`. Actual cost on comparable prior jobs comes from the `production_work_orders` actual-cost columns in the dataset.